**"Analyze fundraising performance"**

"Analyze fundraising performance" is a task that Claude Academy offers for trying Claude. Claude analyzes performance across email, events, direct mail, social media, and other channels. The analysis has two goals: to identify the highest-return investments, and to optimize resource allocation for maximum fundraising impact. It is listed under "Try a task" on the Claude product page.